**My job runner hands secrets to Python as function arguments, and I can't easily set env vars there. Does the Voyage AI client insist on one?**

It doesn't. The `voyageai` Python package accepts the key in two ways. For your runner, pass it in code with the `api_key` argument:

```python
import voyageai

vo = voyageai.Client(api_key="<your model API key>")
```

Where you do control the environment, set the variable first:

```bash
export VOYAGE_API_KEY="<your model API key>"
```

Then `voyageai.Client()` with empty parentheses reads `VOYAGE_API_KEY` automatically. The variable is a convenience, and either route gives you a client that's ready to call `embed()`. If the key is a model API key created in MongoDB Atlas, the package must be version 0.3.7 or later.